**`oidc.use_proxy` in the Claude apps gateway**

`use_proxy` sends the gateway's own identity provider (IdP) requests through a forward proxy. By default the discovery, JWKS, token and userinfo requests go direct to the IdP. On v2.1.227 or later, set the key in `gateway.yaml`:

```yaml
oidc:
  use_proxy: true
```

Also set `HTTPS_PROXY` or `HTTP_PROXY` to an `http://` proxy URL in the gateway's environment. The `ca_cert_pem` setting and the gateway's SSRF guard apply on the proxied path as well.